"Agent loop" names the program at the center of an integration with Claude's computer use tool (`computer_toolset_20260801`). It handles communication between Claude and the sandboxed computing environment. In each cycle Claude requests actions such as `left_click`, `type` or `screenshot`, the application runs them, and the results, including screenshots and command outputs, are sent back to Claude. The cycle repeats without user input, which lets Claude continue working on a desktop task across many API calls.